`.backend(...)` on `AnthropicOkHttpClient.builder()` is where an Anthropic Java SDK (2.x) client is aimed at Amazon Bedrock. It receives `BedrockBackend.fromEnv()`, imported from `com.anthropic.bedrock.backends`. The client then sends requests with `client.messages().create(params)`, using a Bedrock model ID such as `global.anthropic.claude-opus-4-6-v1` for Claude Opus 4.6.

```java
AnthropicClient client = AnthropicOkHttpClient.builder()
    .backend(BedrockBackend.fromEnv())
    .build();

MessageCreateParams params = MessageCreateParams.builder()
    .model("global.anthropic.claude-opus-4-6-v1")
    .maxTokens(1024L)
    .addUserMessage("Name three rivers in Europe.")
    .build();

Message response = client.messages().create(params);
response.content().stream()
    .flatMap(block -> block.text().stream())
    .forEach(textBlock -> IO.println(textBlock.text()));
```

The final stream prints the text of each text block in the reply.